**Q: The intake part of a legal-clinic practice-area guide is just a list of questions for students to ask new clients, isn't it?**

Questions are only one of four lists. In a guide written by `/legal-clinic:build-guide`, a skill in the legal-clinic plugin of Anthropic's claude-for-legal repository, the Intake section holds:

- **Questions to ask**, which supplement or replace the plugin's generic intake defaults.
- **Red flags**, which are to be surfaced in the intake summary if they are present.
- **Good-fit criteria**, describing the cases the clinic takes.
- **Refer-out criteria**, describing the cases the clinic does not take.

The supervising attorney supplies all four during the interview, so the guide covers case screening as well as the client conversation.